An application that rewrites earlier turns of a conversation may have escaped errors on Claude Fable 5.1, but after moving to the current Fable no account is exempt from the check on edited history. A second limit affects conversations moved between accounts, because thinking blocks are usable only in the producing account or a linked one. Both rules describe Claude Fable 5.2, `claude-fable-5-2`, and the every-account enforcement counts among its breaking changes.